**Blocked tools after a policy mistake on a managed MCP server**

A managed MCP server that stayed in place while one or all of its tools were blocked, alongside a configuration error, matched a change in Claude Desktop v2.37337.1 (released 2026-10-13). One blocked tool pointed to a value outside `allow`, `ask` and `blocked`; all tools blocked pointed to a policy that was not a map of tool names. The app had previously dropped such an entry. The field to check is `managedMcpServers[].toolPolicy`.